**Network callbacks of the Zoom Video SDK Windows delegate**

`onUserVideoNetworkStatusChanged`, `onUserNetworkStatusChanged` and `onUserOverallNetworkStatusChanged` report network status in the Zoom Video SDK's `IZoomVideoSDKDelegate` on Windows; the middle one covers a specific `ZoomVideoSDKDataType`. `onProxyDetectComplete`, `onProxySettingNotification` and `onSSLCertVerifiedFailNotification` handle proxy and certificate events. `onShareNetworkStatusChanged` is in the interface as well, but it is deprecated.

```cpp
void onUserVideoNetworkStatusChanged(ZoomVideoSDKNetworkStatus status,
                                     IZoomVideoSDKUser* user) override {}
void onUserNetworkStatusChanged(ZoomVideoSDKDataType type,
                                ZoomVideoSDKNetworkStatus level,
                                IZoomVideoSDKUser* pUser) override {}
void onUserOverallNetworkStatusChanged(ZoomVideoSDKNetworkStatus level,
                                       IZoomVideoSDKUser* pUser) override {}
```